# Decision Guide: Which Permission Mode in Claude Desktop's Code Tab?

A permission mode determines whether Claude Code, running in the Code tab of Claude Desktop, asks before it edits files, runs commands, or both. Change it from the mode selector under the prompt box or from **Permission mode** in the **+** menu, whichever your window shows. Enterprise admins can restrict the modes on offer.

**You want to approve changes yourself.** Choose **Manual** (`default`). Claude asks before edits and commands, and you accept or reject each change from a diff.

**You trust the file changes and want to iterate faster.** Choose **Accept edits** (`acceptEdits`). File edits and common filesystem commands such as `mkdir`, `touch`, and `mv` are accepted automatically. Outside a cloud session, other terminal commands that aren't read-only still prompt. In most cloud sessions, most shell commands and file edits proceed without asking.

**The task is complex.** Choose **Plan** (`plan`). Claude explores by reading files and running commands, then proposes a plan before doing the work. After approving it, move to Accept edits or Manual.

**You want no routine prompts, with a check in place.** Choose **Auto** (`auto`). A background classifier confirms that actions such as most shell commands and network requests match your request before they run. Auto needs Claude Opus 4.6 or later, Sonnet 4.6 or later, Haiku 5.5, or a Fable model.

**You are inside a sandboxed container or VM.** Only there should you use **Bypass permissions** (`bypassPermissions`), the equivalent of `--dangerously-skip-permissions`. It skips most prompts. Checks can still block actions that no mode auto-approves, along with desktop actions like deleting a session, although archiving a session runs. Cloud sessions don't offer this mode.